**Optional headers when downloading a file from the Claude API**

A request for a file's content can carry a version string and a workspace ID as headers, and neither one is marked as required. On the Claude API's Download File method (`GET /v1/files/{file_id}/content`), the version goes in the header `anthropic-version` and the workspace ID goes in the header `anthropic-workspace-id`. Each of these is an optional string.

```bash
-H 'anthropic-version: 2026-10-21'
-H "anthropic-workspace-id: $ANTHROPIC_AWS_WORKSPACE_ID"
```